No paid upgrade is required to speak a prompt instead of typing it in the Claude mobile apps. A person on the Free plan can do it, and so can people on Pro, Max, Ultra, Team, or Enterprise, because dictation in Claude for iOS and Android is open to every Claude user. Anyone planning to dictate in Spanish, Hindi, or another non-English language should know that such support is in beta.